# Glossary: Terms Behind the Newer Claude API Web Tools

**Server tool.** A tool that the Claude API runs itself, such as web search or web fetch. A call appears in the response as a `server_tool_use` block, and you do not execute it.

**Dynamic filtering.** A feature of the `_20260209` and later versions of web search and web fetch, in which code execution runs internally to filter search results. Because of that internal step, these versions fall outside Zero Data Retention (ZDR) eligibility by default.

**Execution container.** The environment where the filtering code runs. The API provisions code execution for the request automatically when dynamic filtering runs, so your `tools` list needs no `code_execution` entry, and a single container serves both tools. If you add a `code_execution` tool anyway, pick `code_execution_20260120` or later, because the API rejects older versions next to these web tool versions.

**Caller.** The party that invokes a tool, set by the `allowed_callers` field. The value `"direct"` means Claude calls the tool itself, and a value such as `"code_execution_20260120"` means the call comes from inside a code execution container. A tool can allow either or both. With the field omitted, the `_20260209` web tools accept only the code execution caller, and earlier versions use `["direct"]`.

**Result block.** The output of a server tool, for example `web_search_tool_result`. In a streamed response it travels in the normal server-sent events (SSE) flow and is complete in one `content_block_start` event, without deltas.

**`input_json_delta`.** The streaming event that follows `content_block_start` for a `server_tool_use` block that Claude calls directly, the same pattern a client `tool_use` block follows. Some tools have their own event names that differ.